YUV420 (I420) buffer sizes for 1080p and 360p appear in the Zoom plugin's Raw Video Capture example for the Zoom Video SDK on Windows. A 1080p frame (1920×1080) has a Y (luminance) buffer of 2,073,600 bytes and U and V (chrominance) buffers of 518,400 bytes each, for a total of 3,110,400 bytes. A 360p frame (640×360) has a Y buffer of 230,400 bytes and U and V buffers of 57,600 bytes each, for a total of 345,600 bytes.